**Checking audio and visuals after generating a video**

Producing a video with a tool such as FFmpeg does not show Claude whether the result is right, because Claude operates blindly unless it can observe its output. Two things need confirming: that the spoken dialogue sits in the correct places and that the visual elements look the way they should. Both checks belong, alongside generation itself, among the requirements of a Claude video creation agent.